**Q: What fields does an action instance have in the Claude Agent SDK email-agent demo? A full sample would help.**

An action instance is a template that the agent has filled in with parameters. The example in the demo's Actions Specification (v2) has eight fields:

```typescript
{
  instanceId: "act_" + generateId(),
  templateId: "send_payment_reminder_acme",
  label: "Send payment reminder to ACME Corp for Invoice #2024-001",
  description: "Invoice #2024-001 ($5,000) is 15 days past due",
  params: {
    invoiceNumber: "INV-2024-001",
    amount: "$5,000",
    dueDate: "December 15, 2024",
    daysPastDue: 15
  },
  style: "primary",
  sessionId: currentSessionId,
  createdAt: new Date().toISOString()
}
```

`instanceId` is the prefix `act_` plus a generated ID, while `templateId` names the template being used. `label` and `description` are the user-facing text, `params` holds the values for the operation, and `style` sets the button type. `sessionId` is the current session's ID, and `createdAt` is an ISO timestamp.